**I authenticate Claude Code with an API key rather than a claude.ai subscription login. Are skills from MCP servers available to me?**

Yes, with limits. MCP skills are on with an API key, a Console login, or a long-lived token from a Pro, Max, Ultra, Team, or Enterprise plan. For these three sign-in types, claude.ai connectors don't load, so you can use skills only from other MCP servers.

Organization settings can switch the feature off. With an API key, a Console login, or a long-lived token, MCP skills are off if your organization uses zero data retention or customer-managed encryption keys, or if it has product feedback turned off.